**Strict enums for the `evaluation` object: safe or not?** I've modeled Claude Managed Agents tool-use events with closed enums, three policy types and two reason codes, and deserialization fails on anything else. Good practice?

Loosen both enums. In Claude Managed Agents (beta), the `evaluation` object on a tool-use event explains the call's permission check. Its `type` names the policy behind the outcome (`always_allow`, `always_ask` or `auto`), and under `auto` an `ask` or `deny` outcome also carries a `reason_code` such as `indeterminate` or `high_risk`. Your client should tolerate a `type` or a `reason_code` that it doesn't recognize, so give each field a fallback case instead of a parse failure. The outcome itself is also in the event's top-level `evaluated_permission` field, as `"allow"`, `"ask"` or `"deny"`.